Before booking an afternoon with her senior analyst, a data team lead at a streaming company wants to know what the session will involve. They plan to have Claude build a first guide to their warehouse, and she would like to tell him what comes in which order.

Building a new skill from scratch is Bootstrap Mode of the data-context-extractor skill, part of Anthropic's Data Analyst plugin, and it runs in four phases. Phase 1, Database Connection & Discovery, identifies the warehouse and explores its schema. Phase 2, Core Questions, is the interview about entities, identifiers, metrics, data hygiene and gotchas. Phase 3, Generate the Skill, writes SKILL.md and the reference files. Phase 4, Package and Deliver, zips the files and presents them with a summary of what was captured. Since the interview follows schema discovery, his explanations come after the key tables are known.